**Q: How prescriptive should a skill be?**

A: It depends on the task. The skill-creator skill in Anthropic's financial-services repository has a principle named "Set Appropriate Degrees of Freedom," which says to match the level of specificity to the task's fragility and variability. Freedom here means how much room the skill leaves Claude to choose its approach. The principle's analogy pictures Claude exploring a path. A narrow bridge with cliffs needs specific guardrails, which corresponds to low freedom. An open field allows many routes, which corresponds to high freedom. The author's job is to judge which kind of terrain the task resembles and write the skill to fit.